# Inline Visuals in a Claude Conversation

Some ideas have moving parts that a paragraph cannot show. For these, Claude can build a visual as part of its answer in a chat. This is called an inline visual: a diagram, a chart or something interactive, made for the specific question that was asked and woven into the explanation around it.

An inline visual can start in two ways. Claude produces one on its own when a visual would help the explanation, and a person can also ask for one directly.

An inline visual is not a full artifact. The diagram streams in at the spot where the text of the answer would otherwise have appeared, and the conversation keeps going afterward.

Inline visuals can carry controls that the user manipulates, such as sliders and things to drag. Consider a student of orbital mechanics who asks why a planet speeds up near the sun and why it cannot simply go fast the whole time. Claude answered with three linked views of the same mechanism, all tied to a single slider. The response showed an elliptical orbit with equal-area sectors at aphelion (the farthest point from the sun) and perihelion (the closest point), gravity well and energy budget panels, and an orbit eccentricity slider. Because one slider drove all three views, the speed-distance trade-off ran in each of them at once. Dragging it revealed the answer: the energy bar held the total fixed, so speed and distance had to trade against each other.